**Q: I've been hill-climbing my Claude app against one eval for a while and want to update the runner's dependencies mid-loop. The cases are unchanged, so scores stay comparable, right?**

Identical cases don't guarantee that. If the serving platform or the harness changes execution semantics partway through, such as environment reuse, batching or defaults, the rounds stop being comparable. A score difference might then reflect the platform shift instead of your edit.

Pin the eval runner and its dependencies for the whole loop, and leave the update until the loop ends.

Also verify the semantics you depend on from run artifacts rather than assuming them. If your eval relies on one environment per case, for example, check what the runs actually recorded to confirm that each case got its own environment.